A nonprofit's developer installs an MCP tunnel for Claude Enterprise with Docker Compose so that Claude can search a donor database. Setup fails, and the log complains about `tunnel.id`, a name that appears nowhere in her files.

The setup component reports a failure by logging `init failed` along with the cause. On Docker Compose, that log uses the Helm chart's names, so she has to translate them:

| Name in the log | Docker Compose location |
| --- | --- |
| `tunnel.id` | `TUNNEL_ID` in `.env` |
| `tunnel.domain` | `TUNNEL_DOMAIN` in `.env` |
| A key of the `mcp-tunnel` Secret | A file in `data/` |

On a Helm install named `mcp-tunnel`, this command prints the setup log:

```bash
kubectl -n mcp-tunnel logs job/mcp-tunnel-setup
```

Once the cause is corrected, she runs setup again, unless the fix for that particular error calls for a different step.